After a long week of client meetings, a business development associate has a pile of follow-up work: look up a few existing entries, add two new ones, and correct one that is out of date. He would like to handle all three kinds of task from his conversation with Claude.

His firm keeps these records in Intapp Celeste, so the Intapp Celeste connector on the Claude Marketplace fits the job. The connector links Claude to Intapp Celeste products, and it covers three actions: users can search, create and update records across the Intapp Celeste portfolio. That matches his list exactly, since finding entries is a search, adding them is a create, and fixing the stale one is an update. The listing says this comes with "secure, compliant retrieval", which is its own characterization. He adds the connector with the listing's "Add to Claude" button.